To save time, an engineer at a toy manufacturer plans to give agents the same kind of token that staff get at sign-in: renewable, and accepted across internal systems.

Agents in a self-hosted Claude Managed Agents deployment need something narrower. When the deployment trades a workload authorization grant (a JWT that it signs) for access, the OAuth authorization server issues a short-lived bearer token and no refresh token. The token's audience is one that only the MCP server named in `resource` accepts, where the MCP server is the tool server that agents call.

The plan carries a specific danger if this authorization server also issues the deployment's single sign-on tokens. The engineer must get the `audiences` of the deployment's `auth.issuers` entry and keep those values out of agents' tokens. Otherwise, an MCP server that receives such a token could call the deployment's API.